Working with customers inspired a set of best practices at Anthropic's Applied AI team for speeding up development and making processes run faster. The method is to integrate Claude at every stage of the software development lifecycle (SDLC). Several of these practices are collected in a Claude Academy course, and its title is "The AI-native SDLC playbook".